Managing plugins in a Claude Enterprise organization involves five kinds of object: the plugins themselves, their versions, the installation settings that determine access to organization-owned plugins, the shares that members make of their own plugins, and plugin marketplaces. Each of the five is a resource in the Plugins API, and the endpoints across them total 18.